**Self-check: true or false on Claude Tag read-only mode**

Assume the mode is on, and decide before reading each answer.

**1. Any organization can use the Claude Tag API.**
False. It is available to Claude Enterprise organizations only, and it is in beta under the header `experimental-claude-tag-2026-10-21`.

**2. An organization owner can override a refusal.**
False. The mode governs changes that people make in claude.ai and Slack, and a refusal applies to owners as well.

**3. A channel can be set up in claude.ai's administrative settings.**
False. That action is refused.

**4. A channel can never leave Claude Tag by a person's action.**
False. Removal is usually refused, but it goes through if the channel has a setting that stops the API from removing it. Deleting the channel in Slack is also allowed and removes it from Claude Tag.

**5. An owner can connect a new Slack workspace or Enterprise Grid.**
True. Afterward, adding one of the connected Grid's workspaces by hand is refused, while using Claude in that workspace for the first time is allowed and sets it up automatically.

**6. The on-call Bundle is frozen in place.**
False. A Bundle holds things such as instructions and credentials that give Claude access. People may attach, detach, or delete the on-call Bundle, and a channel's own Bundle, wherever attached. What is refused is converting a Bundle to on-call status or back to normal.

**7. Whatever the mode refuses, the API can do.**
False. Attaching a Bundle to a group direct message, disconnecting a workspace or Grid, and making a refused setting change on the Slack defaults (Claude Tag's **Slack** page in claude.ai) are among the changes the API lacks, mode on or off. An organization owner must turn read-only mode off before making them.